A developer at a regional bakery chain has a year of sales numbers in a spreadsheet export on her laptop and wants a Claude agent to analyze it. The agent runs in Claude Managed Agents, so the data has to reach the platform before any session can work with it.

The Anthropic Java SDK handles this with a file upload on the beta files client. She passes a local `Path` to `FileUploadParams`, from the package `com.anthropic.models.beta.files`:

```java
import com.anthropic.models.beta.files.FileUploadParams;
import java.nio.file.Path;

var file = client.beta().files().upload(FileUploadParams.builder()
    .file(Path.of("data.csv"))
    .build());
System.out.println("File ID: " + file.id());
```

The value to keep is `file.id()`. That ID is how she refers to the uploaded file later, when she mounts it in a session for the agent.